Reading from, writing to and acting on enterprise systems such as Salesforce, Snowflake and NetSuite in real time is what one Claude marketplace listing says its product lets Claude do. The count it gives is 350+ enterprise data sources, reached by way of a single Model Context Protocol (MCP) server that is remote and fully hosted. The product making this claim is CData Connect AI.